Auditing how an agent's saved notes changed, or rolling one back to an earlier point, requires a record of every change. Claude Managed Agents memory stores (public beta, header `agent-memory-2026-07-22`) keep that record for you: whenever a stored text file is mutated, the platform writes an immutable snapshot, and these snapshots build up for as long as the parent memory lives. The snapshots are called memory versions, and their IDs take the form `memver_...`.